**A custom tool call left waiting while the session tool runner is active**

An event loop that confirms only built-in and MCP tool calls has a hole when paired with the Claude Managed Agents session tool runner in Python: a custom tool call paused for approval gets no reply, because the runner runs allowed calls but never confirms any. The loop should not run the tool itself to compensate. The fix is to widen the condition guarding `evaluated_permission == "ask"` so that it matches `agent.custom_tool_use` events too.

```python
TOOL_EVENTS = {"agent.tool_use", "agent.mcp_tool_use", "agent.custom_tool_use"}
paused = event.type in TOOL_EVENTS and event.evaluated_permission == "ask"
```